A redirect URI without a port, like `http://127.0.0.1/callback`, is not enough for a provider that demands one. Terminal login to a self-hosted Claude Managed Agents server handles this case with a fixed port used on both sides. The administrator registers something like `http://127.0.0.1:8123/callback` in the identity provider. Developers then supply the same address to `cma-server-admin login` through `-listen 127.0.0.1:8123`. To see what other flags the command accepts, a developer adds `-h`.